Nadia manages customer success at a software company. She studied everyone with an active account, found that they love the reporting feature, and plans to tell leadership that reporting keeps customers loyal.

Her data leaves out the people who left. The `/validate-data` skill, part of the data plugin in Anthropic's knowledge-work-plugins repository, names this survivorship bias: analyzing only entities that exist today while ignoring those that were deleted, churned or failed. Its examples include studying "current users" and missing churned ones, looking at "companies using our product" and ignoring those that evaluated it and left, and studying "successful" outcomes without "unsuccessful" ones.

The skill's prevention is a single question to ask before drawing conclusions: "who is NOT in this dataset?" For Nadia, the answer is every customer who cancelled, and her conclusion about loyalty has not examined any of them.